A scientist editing a manuscript in live LaTeX or Markdown, or opening notebooks, PDFs, interactive HTML, and spreadsheets, can do so within Anthropic's Claude Science app. Small molecules, genome tracks, multiple sequence alignments, DNA sequences, and protein structures are displayed there natively too. The native display of these scientific objects comes from what Anthropic calls the built-in scientific renderers of Claude Science.